**Six areas of work and the components that cover them**

Website hosting, analytics and search data, Apple Ads, Google Business Profile, ChatGPT Ads and marketing reports each have a matching component in one Claude marketplace plugin. In that order, the components are `ai-server`, `analytics-search`, `apple-ads`, `business-profile`, `chatgpt-ads` and `client-reporting`, and all six are tied to Opus Growth. They are the items that the listing for OG Ads Manager shows as included.